At `low` effort, Claude Fable 5.2 is suited to quick back-and-forth, tasks that are well specified, and workloads with high volume, with intelligent and fast subagents as one example. Effort is the setting behind how much the model thinks and how many tokens it spends. On coding evaluations, Claude Fable 5.2 does better at `low` than past models did at that level. Anthropic's testing found its score close to what Claude Fable 5.1 reached at higher effort.